**Allowing a reviewer in a Claude Code watch**

Allowing a reviewer is the remedy when Claude passes over that person's comments during a watch. A watch is Claude's ongoing work on a pull request from your Claude Code session, which begins after the review by `/ship` or when you type `/steward`. The step applies to private repositories on bitbucket.org or Azure DevOps. It isn't available in a limited watch, the kind that runs in a session without `/ship`'s commit and push, because that kind doesn't support adding a reviewer.